A pharmacy chain deploys its MCP tunnel for Claude Enterprise with Helm and has turned on the chart's egress policy. Its stock-lookup MCP server runs in the same namespace as the release and has never been listed anywhere in that policy. Now an engineer is adding a route to the private authorization server for OAuth sign-in.

With the egress policy on, the route needs a companion change: the authorization server must also be added to `networkPolicy.egress.mcpServers`. This is a top-level chart value, separate from the proxy settings under `gateway.config`.

There is a side effect to plan for. A default rule allows all pods in the release's namespace, and the first entry in `networkPolicy.egress.mcpServers` ends that rule. Because the chain's list is empty, the engineer adds the stock-lookup server, and any other servers, along with the authorization server.